## Telling Claude that a tool argument takes a file

To let a user ask Claude to save a PDF through a connector, the MCP tool needs one argument that Claude recognizes as holding the file. That argument sits at the top level of `inputSchema`, has an object schema, and carries a marker. This excerpt leaves out the object's `properties` and `required`:

```json
"file": {
  "type": "object",
  "description": "A PDF of up to 50 MiB.",
  "x-mcp-file": { "accept": ["application/pdf"], "maxSize": 52428800 }
}
```

An argument marked this way is called a file argument, and the marker is `x-mcp-file`. Support depends on the experimental `io.modelcontextprotocol/files` extension and MCP revision 2026-07-28.